**Two file tools with different jobs**

*So my Claude API helper fixes config files, and I'd also like it to keep track of what it learned from one chat to the next. Both involve files, right? One tool or two?*

Two, and both have schemas published by Anthropic. For the fixing, use the text editor tool, which views and modifies text files to debug, fix, and improve code. For the remembering, use the memory tool, which stores and retrieves information across conversations in files you control.

Each is a client tool, meaning the work happens in your application. Claude sends a `tool_use` block describing what it wants done, your code performs the file operation, and you return the outcome in a `tool_result` block.